A tabletop-campaign note keeper needs only two network settings for Claude: a shorter connect deadline and a proxy address. Its developer would rather not track which third-party HTTP package matches which SDK release.

The `anthropic` Python SDK re-exports the relevant classes itself: `anthropic.Timeout`, `anthropic.DefaultHttpxClient`, `anthropic.DefaultAsyncHttpxClient` and `anthropic.DefaultAioHttpClient`. In 1.x they are the preferred way to configure HTTP wherever they let a module drop its HTTP-library import entirely. All four are unchanged from 0.x and are already built on `httpx2`, the fork of `httpx` that 1.x uses.

```python
import anthropic

client = anthropic.Anthropic(
    timeout=anthropic.Timeout(60.0, connect=5.0),
    http_client=anthropic.DefaultHttpxClient(proxy="http://proxy.example"),
)
```

A module that needs something beyond these, such as an `HTTPTransport`, takes that object from `httpx2`.